**Project tag endpoints and project IDs**

The project tag endpoints of the Admin API, in beta for eligible Claude Enterprise organizations, read and set labels such as `cost_code` on claude.ai projects. They don't list projects. The project ID has to come from another place, and that place depends on the kind of project. A classic project, with an ID starting `claude_proj_`, has different sources from a project in the new projects experience, whose ID starts with `chan_`.